An export from a chemical distributor's billing tool fails validation because one cost line has no department to receive it. The tool's design assumed that every cent of Claude spend maps to a claude.ai project.

That assumption doesn't hold for reports by project and project tag in the Usage and Cost Analytics API, a beta feature for Claude Enterprise organizations with access to project tags. Some cost is listed under no project, and a `null` marks it. Two examples are part of the cost of each claude.ai Research run, and most usage from before reporting by project became available to the organization.

The tool needs a deliberate rule for the `null` row before charging anything back, for instance an overhead account chosen by finance. Keeping the row also preserves the check that all rows add up to the ungrouped total.